The implementation of a user-defined tool is never received by Claude. On the Claude API, a user-defined tool is one whose schema the developer writes and whose code the application runs. Two things about such a tool do reach the model: the schema that the developer provided and the result that the application returned after running the operation.